The founder of a twelve-person design and development agency wants a coding agent for her staff and needs to know the price and what else comes with it.

Claude Code is included with the Claude Team plan, from $20 per seat per month, billed annually. Seat management is self-serve, and additional usage is charged at standard API rates. The plan lists:

- Claude Code with Code Review, scheduled tasks (beta) and contribution metrics (beta)
- Claude Cowork, Artifacts and more
- Claude Tag, Microsoft 365 and enterprise search
- SSO, central billing and admin controls
- Mixed seat types and up to $500 a month in pooled API credits

Usage limits apply. The price doesn't include applicable tax, and prices and plans are subject to change at Anthropic's discretion.